**Keeping old memories readable while writing elsewhere**

An agent may still need the knowledge in an overgrown memory store even though nothing more should be added there. Claude Managed Agents memory stores (beta), which persist information across sessions, handle this with two attachments. A fresh store receives everything the agent writes from then on. The original stays available for reading alongside it, attached with `read_only` access.